A grant writer left a university lab in the middle of an application, and the lab's director, Dr. Osei, needs her drafts. She has been removed from the lab's Claude Enterprise organization, and her chats no longer open for anyone else. He considers inviting her back just to copy the text out.

A data export avoids that. The Primary Owner of a Claude Team or Enterprise organization can export a member's project data and chats, and the export includes a removed user's data. As Primary Owner, Dr. Osei can run it from his own account. Two limits apply: the organization's data retention settings may affect what the export contains, and data exports don't yet include the new version of projects (beta).